Caching a tool's output in Go, when the Claude API's beta tool runner drives the loop, is done from within the handler function. The marker goes on the content block that the handler returns, for example a text block with its `CacheControl` field filled in. Placing it one level up does not currently work: the enclosing `tool_result` block, which carries a tool's output back to Claude, has a `cache_control` that the Go runner gives no way to set.